**Which keys go in the dict for an unrun browser call?**

*Python, no tool runner. My skipped-call dict has `type`, `tool_use_id` and `content`. Missing anything?*

Two keys: `toolset_name` and `is_error`. With the beta browser toolset in Anthropic's Python SDK, calls that follow a failed call in the same turn are answered but never executed, and you build that answer by hand:

```python
results.append(
    {
        "type": "tool_result",
        "tool_use_id": call.id,
        "toolset_name": call.toolset_name,
        "content": "Not executed: an earlier action in this turn failed.",
        "is_error": True,
    }
)
```

Here `call` is the skipped `tool_use` block and `results` is the list you send back in the next `user` message. Copy both the ID and the toolset name from the call. The `content` string must be exact. Don't pass this call to `browser.tool_result(call)`, since that is the path for calls you run.